# Exercise: Pairing Tool Calls with Results in a Bedrock Session

**Task.** A dashboard reads a Managed Agents session on Amazon Bedrock through the beta List Events endpoint. Its author made three assumptions. Decide whether each one holds.

1. Every tool result has a type starting with `agent.`.
2. A custom tool's result can be matched to its call by id.
3. Pending calls can be discovered by waiting for `session.status_idle`.

For reference, the agent event types are `agent.message`, `agent.thinking`, `agent.tool_use`, `agent.tool_result`, `agent.custom_tool_use`, `agent.mcp_tool_use`, `agent.mcp_tool_result`, `agent.mcp_elicitation`, `agent.thread_message_received`, `agent.thread_message_sent` and `agent.thread_context_compacted`.

**Answer 1: false.** A built-in tool call can produce either an `agent.tool_result` or a `user.tool_result` event, and the dashboard needs to handle both. Custom tool results are user events too, because the client provides them as `user.custom_tool_result`.

**Answer 2: true.** The result's `custom_tool_use_id` equals the id of the `agent.custom_tool_use` event. This Python function takes the response's `data` array and indexes the results:

```python
def custom_results(data):
    return {
        e["custom_tool_use_id"]: (e.get("content"), e.get("is_error"))
        for e in data
        if e["type"] == "user.custom_tool_result"
    }
```

It uses `.get` because both fields are optional. When present, `content` holds text, image, document or search result blocks, and `is_error` is a boolean that reports whether execution failed.

**Answer 3: false.** An idle event's `stop_reason.event_ids` can list the id of a call that awaits a confirmation or a custom tool result, yet the idle event may be long delayed or may never come. The tool use event already supplies the id.